**Per-call permission decisions in Claude Managed Agents**

Knowing a tool's name is not always enough to predict whether a Claude Managed Agents call will execute. One call to `write` might run immediately while another is held for approval or denied, since the server looks at each call's input and at what the session contains so far. Running, denial and pausing are the only possibilities, and every call gets exactly one. This behavior comes from the permission policy `{"type": "auto"}`.